Mei, a wedding photographer, already switched off sharing for a Claude conversation that had turned up in search. The link no longer opens, yet Google still lists it, and she has noticed the same text on an archive website she doesn't run.

These are two separate problems left over from a public link, the shared chat snapshot offered on Free, Pro, Max, and Ultra plans. For the Google listing, search engines remove dead pages on their own recrawl schedule, but Mei can speed things up with Google's Remove outdated content tool now that sharing is off.

The archive site needs a different step. Turning off a public link disables it on claude.ai and can't remove a copy someone else saved. When a third-party site holds a copy of the chat, Mei has to contact that site directly.